For an internal dashboard, a university web developer wants to show a timeline of when materials were added to a department's Claude project. Before writing his own sorting routine, he checks what the response already gives him.

The Claude Compliance API's List project attachments endpoint (`GET /v1/compliance/apps/projects/{project_id}/attachments`) returns three top-level fields. `data` is an array in which each entry is either a `ProjectFile` (a binary file) or a `ProjectDoc` (a plain text project document). The entries are sorted chronologically by `created_at`, and ties are broken by `id`, so the order suits a timeline as it arrives. `has_more` is a boolean that tells whether more records exist beyond the current result set. `next_page` is a string or null, and its value goes into the `page` parameter of the following request.